The agent behind a fantasy-novel writing app keeps a running file of characters, places and plot threads. After months of drafting, that file is huge, and every time the agent opens it, the contents crowd out the chapter being edited.

The file belongs to the memory tool on Claude Platform, which stores information across conversations in files that the developer's own handler reads and writes. Size control is therefore the handler's job. It should track how big each memory file is and set a ceiling on how far a file may grow. A second limit is worth considering for reads: cap the number of characters that the `view` command sends back. Claude can then page through the remainder of the file with `view_range`. One cap bounds storage, and the other bounds how much text a single read adds to the context window.